# Four mutations compared: what the TRES matching skill can change

In the TRES Finance plugin for Claude Code, the `tres-invoice-bill-matching` skill has four mutations, which are GraphQL operations that write data. The skill tells Claude never to run one without an explicit yes from the user.

**`matchApAr`** pairs a sub-transaction with an invoice or a bill. It is the call that actually links the records.

```graphql
mutation Match($entityType: String!, $matches: [SubTxMatchInput]!) {
  matchApAr(entityType: $entityType, matches: $matches) {
    results { subTxId entityId depositAccountId }
  }
}
```

**`setManualFiatValue`** aligns a transaction's fiat value, setting it to the amount of the invoice or bill. It runs only if the user opted in. Unlike the other three, it carries a note that its arguments should be verified at runtime.

**`syncSpecificTransactions`** pushes transactions to the connected ERP, the accounting system such as Xero, QuickBooks Online or NetSuite. The skill describes the sync as visible in the ERP and harder to undo than the match, so it gets its own confirmation.

**`manualUnmatchSubtransactions`** works in the opposite direction from `matchApAr`: it undoes a match. The skill uses it on the user's request.

Three TRES MCP tools support these writes without being mutations themselves. `get_viewer` establishes which organization the session is connected to. `introspect` and `build_query` handle schema discovery, and the skill tells Claude to call them instead of guessing when an operation fails with "unknown field" or "invalid enum". It names operations marked for runtime verification, such as `setManualFiatValue`, as the ones most likely to need that check.